**Where does the login configuration go?**

A ferry operator's office staff use claude.ai under Claude Enterprise, while two developers build a timetable assistant on the Claude API. One developer is told to make the company login work for both groups, and he plans to configure each organization separately.

Single sign-on is configured one level higher. A company with Claude Enterprise normally also has a **parent organization**, which holds linked organizations. A linked organization can be a Claude Enterprise organization (for Claude apps such as claude.ai) or a Claude Console organization (for building with the Claude API). Single sign-on is set up on the parent for all of them, so when both of the ferry operator's organizations are linked, he does the setup once, on the parent.

A parent is not a requirement for API work: a Claude Console organization can also stand alone, with no parent.